Replaying events is how a film-production company's asset map stays current: an upload adds a row, and a removal event drops it. Months in, the map lists dozens of storyboards and conversations that fail when opened, and the developer files it as lost events.

Nothing was lost. The Activity Feed of the Claude Compliance API (`GET /v1/compliance/activities`) records no delete event in these two cases:

- A file removed along with its chat produces no `claude_file_deleted` activity.
- A chat removed by the organization's retention policy produces no `claude_chat_deleted` activity.

So the absence of a delete event doesn't prove that content exists. For a file, the map should also look for `claude_chat_deleted` on its chat. For a chat, a read helps: one removed by retention policy returns 404 `Chat conversation not found`, a body that also covers API deletes and organizations the key cannot read.